**Q: I'm new to quality work. What does the root-cause-capa skill in Anthropic's Claude for Manufacturing plugin do first, before it starts hunting for a cause?**

It builds a timeline. Step 1 of the workflow aligns sensor, inspection, production and maintenance data onto one zone-aware timeline around the event under investigation, so that timestamps from different systems can be compared. The skill's instructions call this "most of the work and the highest-risk step in the skill." The risk comes from how plant systems record time: some log in plant local time, some in UTC, and some are zone-naive, meaning their timestamps carry no time zone at all. Those records have to be placed on a common clock before the later pattern checks run.